**Questions developers ask about tools and cache hits on the Claude API**

Prompt caching lets a request reuse a prefix that was processed earlier. The prefix has three levels, `tools`, then `system`, then `messages`, and invalidating one level also invalidates those that follow it.

*My cache was invalidated. Did the code execution container reset with it?*

The two are separate. Container state in the code execution tool is independent of the prompt cache, so a cache hit or miss is no evidence about the container in either direction.

*My app has a "search the web" switch. What does flipping it cost?*

Both the system cache and the messages cache are invalidated, whether the switch goes from off to on or from on to off. There is a second risk on models with preserved thinking: adding the web search tool invalidates later thinking blocks, and sending those blocks back can produce a 400 error. Making tool changes by appending a message prevents the error.

*Do computer use screenshots matter for caching?*

They do, at one level. Whether screenshots are present affects the messages cache. The underlying rule covers any image: moving between requests with images and requests without them invalidates the messages cache.

*Does the text editor tool need its own caching setup?*

It needs none. The text editor is a standard client tool, as opposed to a server tool such as web search or code execution, and it has no special interaction with the cache. The ordinary rules still hold: `cache_control: {"type": "ephemeral"}` on the last entry of `tools` caches the definitions from the first tool through that marker, and modifying tool definitions invalidates the tools, system and messages caches together.